**How to Review a Performance Advertisement with the Claude for Financial Advisors Checklist**

These steps follow the performance items in `skills/compliance/references/sec-compliance-checklist.md`, the SEC Compliance Checklist for Client-Facing Content that supports the compliance skill in Anthropic's Claude for Financial Advisors plugin.

1. **Pair gross with net.** Find each gross figure and confirm that net performance is shown at least as prominently, with a matching time period and methodology.
2. **Check the periods.** Unless the results belong to a private fund, a portfolio or composite needs 1-, 5- and 10-year periods, or its whole life if that is shorter. The periods must be equally prominent and must end no earlier than the most recent calendar year-end.
3. **Look for implied SEC approval.** Flag any statement or implication that the SEC approved or reviewed a performance calculation.
4. **Test related performance.** All related portfolios must be included, unless the carve-out criteria are met.
5. **Test extracted performance.** The advertisement must provide, or offer to provide, the results of the total portfolio from which the figures were extracted.
6. **Test predecessor performance.** Personnel and accounts must be sufficiently similar, and disclosures must be included.
7. **Test hypothetical performance.** Backtests, projections and targets need policies ensuring relevance to the audience's financial situation and objectives, sufficient information to understand criteria and assumptions, and information about risks and limitations. For mass audiences, they are generally prohibited.
8. **Verify when the stakes are high.** The checklist is a snapshot of the rules as of July 2026, so for high-stakes reviews it calls for a check against current SEC guidance, including the sec.gov Marketing Rule FAQ and Division of Examinations Risk Alerts.